Your database can list a customer as linked long after they have cut the link. Customers are free to remove your app whenever they choose, and Anthropic sends you no word of it, so the record stays stale until your product checks the link status itself. In Linked billing, part of the Claude Platform OAuth beta, customers make this change on their Linked platforms page at platform.claude.com/keys/linked-platforms.